**Q: I just changed the logic of one of the custom detekt rules in the Anthropic Java SDK. My understanding is that I now need to rerun the baseline script. Correct?**

Yes. After editing rule code in the `anthropic-java-detekt-rules` module of anthropics/anthropic-sdk-java, run this script to regenerate violations:

```bash
./scripts/detekt-baseline
```

It regenerates the baseline files, `config/detekt/baseline-*.xml`, which hold pre-existing violations that are meant to be fixed later. Those files are produced by the script and are not edited by hand. The same command closes out the process of adding a brand-new rule, and in that case you also commit the updated baselines.